# Checklist: running the Claude apps gateway on Amazon Bedrock in AWS GovCloud (US)

Pointing the Claude apps gateway at Bedrock in GovCloud changes three things: the upstream's region, the model IDs and the IAM permissions. The gateway's built-in catalog uses `us.` inference profiles, and GovCloud uses `us-gov.` profiles in their place.

1. In `gateway.yaml`, set the upstream's `region` to `us-gov-west-1` or `us-gov-east-1`.
2. See which profiles the account has:

   ```
   aws bedrock list-inference-profiles --region <region>
   ```

3. Add each model you serve to the `models` block, with its `us-gov.` profile under `upstream_model`, keyed by the upstream's name. For an upstream with no `name` field, an entry looks like `bedrock: us-gov.anthropic.claude-sonnet-5`.
4. Set `auto_include_builtin_models: false` so that only the listed models are exposed.
5. In the IAM permissions, replace `arn:aws:` with `arn:aws-us-gov:` and `us.anthropic.*` with `us-gov.anthropic.*`.
6. Confirm that `models` includes both Claude Code's default model and its Haiku model for background tasks.

If either model is missing, add a managed settings policy. Set its `availableModels` key to the `id` of every entry in `models`, and have sessions start on a model that the policy allows. Be aware that the first policy you add can turn off settings from other managed sources.

**Warning for mixed deployments:** when the gateway also has upstreams outside GovCloud, a developer's whole conversation can go to one of them without notice. Prevent it by giving every upstream a `groups` list and keeping each developer's groups on upstreams that are all inside or all outside GovCloud. This needs v2.1.314 or later on the gateway server.